**When spend for an in-house skill drops or turns `null`**

Spend figures for a skill that an organization wrote itself could fall after November 20, 2026: `estimated_overage_spend` could shrink, and `attributed_list_price` could shrink or read `null` in Get Skill Usage. Related symptoms were a smaller `distinct_skills_used_count` total in List User Activity and plugins grouped under a `plugin_name` of `third-party` in Get Plugin Usage. The shared cause was missing names. For chats that its new session counting rule had reached, the Claude Enterprise Analytics API did not get the names of some skills and plugins not made by Anthropic.